**Generic names in a team assistant**

An internal team assistant began with GitHub access and later gained Slack and a calendar. Its functions have labels such as `list` and `send_message`, and the developer can no longer tell from a label which service it touches.

Namespacing solves this for tools defined in the Claude API. When tools cover several services or resources, put the service at the front of each tool's `name`. She renames the pull request listing to `github_list_prs` and the chat function to `slack_send_message`, then applies the same pattern to the calendar with `calendar_list_events`.

The prefix keeps tool selection unambiguous for Claude as the library expands, since a second messaging service would get its own distinct name. It is especially important when using tool search, so she makes prefixes a rule before adopting that feature.